**Keeping the history intact in a tool loop**

To keep his conversation history tidy, Tomasz wrote a filter for his real-estate research bot. After each Claude reply it keeps the visible text and the tool request, and throws away the reasoning parts before sending the tool's output back.

That filter has to go when he uses extended thinking with tools on Claude Sonnet 5.5. Each thinking block carries a signature and is bound to the conversation up to that point. Earlier assistant content, including `thinking` and `redacted_thinking` blocks, must therefore be sent back unchanged on every follow-up request. With the Anthropic Python SDK, he appends the whole assistant turn exactly as it arrived, blocks in their original order, and then the tool results:

```python
full_conversation.append({"role": "assistant", "content": response.content})
full_conversation.append({"role": "user", "content": tool_results})
```

Here `tool_results` is the list of `tool_result` entries answering that turn's `tool_use` blocks.